A developer is building a language-tutoring app on Claude Managed Agents, where a student exchanges many messages with the same agent in one long lesson. She worries that the earlier part of the lesson gets processed from scratch on every turn, making later replies slow and expensive, and she considers trimming old messages herself.

Prompt caching is built into Managed Agents sessions. A session is a stateful interaction with an agent, and within it historical repeated tokens are cached, which reduces both processing time and cost. The earlier lesson content is that kind of repeated history.

She can run the lesson as a session and send each student message as a `user.message` event. To follow consumption, she can read the session's cumulative `usage` object, which reports token counts and `list_cost`.